**Q: Finance plugin for Claude: which command drafts accruals?**

Use the journal entry command:

```
/journal-entry
```

In the Finance plugin for Claude, `/journal-entry` prepares accruals with proper debits and credits. It covers three other kinds of entry as well: fixed asset entries, prepaids and payroll entries. An accountant working through month-end close would therefore use this one command for a prepaid or payroll entry as well as for an accrual. As with all of the plugin's outputs, the entries should be reviewed by qualified financial professionals before use in reporting or filings.